**Call cap (stop) and last-call message (signal)**

The call cap is a maximum number of calls per task that application code imposes on a Claude API agent loop. It belongs to the limits called stops: the model cannot see it, and when it fires the task is simply cut off. That makes it a crude remedy for a loop that never finishes. Its partner is the last-call message, sent on the turn before the cap, which tells the model that its next call will be its final one. With that warning the model can write an answer before the code halts the loop.